**Where and when MCP working groups report**

At the end of January, April, July and October, a new document is due in the GitHub Discussions category of each Model Context Protocol (MCP) working group. Someone who wants to follow a group such as Transports or Registry can look in that category after those dates. These documents are the quarterly updates. The schedule applies to working groups, the groups that Leads run to build concrete solutions for the MCP project.